**How to order a move of Claude API calls out of limited cloud sandboxes**

This procedure is for teams whose code calls the Claude API from a `limited` cloud sandbox in Claude Managed Agents (beta, header `managed-agents-2026-04-01`). Until December 14, 2026, only a small set of restricted calls is rejected. The remaining errors arrive in stages starting on that date, so a call that succeeds today may still need to move.

1. **Relocate the vault calls that are already rejected.** Creating or updating an `mcp_oauth` vault credential with a `refresh` block (named `Refresh` in the C# and Go SDKs) returns 403 whichever organization owns the key. Validating an `mcp_oauth` credential returns 400 with a key from the session's organization, and 400 or 403 with a key from another organization.
2. **Relocate memory writes, which are also already rejected.** Any key gets 403 for API calls that create, update or delete memory stores or memories, archive a memory store, or redact a memory version.
3. **Move the calls covered by the staged rollout.** Adding a file to a session, rotating a repository's token and redeeming a fallback credit (which some Messages API requests do) will return 400 for the session's organization, and 400 or 403 for another organization.
4. **Move the remaining vault writes.** These include creating or updating a vault, creating a `static_bearer` or `environment_variable` credential or an `mcp_oauth` credential with no `refresh` block, updating such a credential's `auth`, and any other credential update, down to a change of `display_name` or `metadata` alone. The error is 403. For keys from the session's organization it starts at a later date.